`max_tokens` is spelled `maxTokens` in the Java and PHP SDKs and `MaxTokens` in the C# and Go SDKs. Whatever the spelling, revisit it when moving from Claude Opus 4.6 or earlier to Claude Fable 5.2, after recounting prompts, because the same text can take more tokens. Compaction triggers need the same second look. Requests with images should budget for higher resolution and token cost, and code that rescales coordinates needs updating.